Claude can opt for generic-looking designs by default, for instance when it builds a digital recipe card. Three prompting techniques steer it toward something more unique. A user can name the target standard ("make this look like work from a top design agency"), frame the task through an expert perspective ("approach this as an experienced designer would"), or ask Claude to grade its output against quality criteria. The preferred design may take several rounds to reach.